**Less visible token use that draws down the budget**

Stopping a response partway in a Code session doesn't exempt its tokens from the budget in Claude Desktop on 3P, and neither does spending them on Claude Code's built-in safety check in **Auto mode**; both are charged from version 6.6395.0. Work done by subagents and by conversation compaction has been charged since the earlier version 5.1231.0. All four draw on the per-window allowance that an administrator configures with `inferenceMaxTokensPerWindow`.